A developer adapting a wealth firm's report layouts wants to add a placeholder for risk numbers on days when the analytics tool was never queried. Before editing, he checks how Anthropic's Claude for Financial Advisors plugin handles it in the drift-analysis template of the portfolio-rebalance-review skill.

The template uses no placeholder there. Risk & Scenario Analysis appears only when the analytics pass ran, under the rule that "a read that did not happen is omitted, never "pending"". A read is a result pulled from the analytics platform. When the pass did run, every figure is the platform's own, quoted and not recomputed. Each figure is also paired with the reference that the report's Data Note names, meaning the policy, model or bands the household is measured against.